The supplier-caused flag is a handoff contract in the Claude for Manufacturing plugin, defined in `supplier-caused-flag.md`, emitted by the `root-cause-capa` skill and consumed by `supplier-quote-request` in Chain 5. The plugin's contracts README in anthropics/claude-plugins-official singles it out as the place where carrying approval state in the payload, meaning who approved the determination and when, matters most. The README's reason is that this determination is commercially significant.